**One clarifying question before a Zoom recommendation**

When a user's Zoom idea is ambiguous, Claude is instructed to hold off on finalizing which Zoom surface to recommend and first ask a clarifying question. The number is one, and the question is supposed to be short. Once that is done, the recommendation among options like the REST API, Meeting SDK or MCP can be locked. This rule is the third workflow step of `plan-zoom-product`, a skill from the partner-built Zoom plugin in the anthropics/knowledge-work-plugins repository.